**Code review: a full-feed poller for the Compliance API**

The pseudocode below reads the Activity Feed of Anthropic's Compliance API on a schedule. Its author wants Security posture activities (`org_security_control_attestation_updated`), which record changes to people's attestations about security controls, to be stored with the rest.

```text
cursor = saved last_id from the previous run
loop:
  page = GET /v1/compliance/activities?order=asc&limit=5000&after_id={cursor}
  for activity in page.data:
    if activity.type is not in known_types: skip
    store(activity)
  if page.data is not empty:
    cursor = page.last_id
    save cursor
  if not page.has_more: break
```

**Query.** The request has no `activity_types[]` parameter, so Security posture activities are already in the responses. Nothing has to be added to ask for them.

A full-feed integration gets two checks for these activities, one on unrecognized values and one on late arrivals. This code fails both.

**The `known_types` test.** Skipping unknown types throws away data. Remove the skip and pass through any `type` the handler does not recognize. Apply the same treatment to unrecognized field values.

**The saved cursor.** Carrying `after_id` from run to run means the poller only requests newer activities. A Security posture activity that becomes queryable late, with a `created_at` already in the past, is never fetched. Add a run that starts with no cursor and sets `created_at.gte` to 4 hours ago, and use `last_id` as `after_id` only to page within that run. Schedule the same loop once a day with a 15-day window.

**Missing deduplication.** Those windows overlap, so the loop must skip any activity whose `id` is already stored.